A wedding planner wants to give her florist access to her Telegram bot, but the allowlist asks for a number and all she knows is the florist's name in a chat.

The Telegram plugin for Claude Code identifies people by numeric user ID, and there are several ways to get it. Pairing captures the ID automatically: under the default policy the florist messages the bot, receives a code, and the planner approves it with `/telegram:access pair <code>`. To find the ID manually instead, the florist can message @userinfobot on Telegram, which replies with their ID. The planner can also forward any of the florist's messages to @userinfobot, which works too. With the number in hand, she adds it directly:

```
/telegram:access allow 412587349
```